**I keep hearing that Cursor's benchmark uses "realistic" prompts. What does one of those tasks actually look like?**

Anthropic's July 2026 customer story about Cursor gives two examples from CursorBench, Cursor's internal benchmark. In the first, the prompt is only a pasted stack trace and the single word "fix." The model must work out the intent, locate the root cause, and validate its change on its own. In the second, the prompt tells the model that the wrong module is broken. That task checks whether the model challenges the user's assumption or follows it into a dead end. CursorBench was built to capture the messy, underspecified ways engineers actually prompt models.